A solutions engineer named Tomás is preparing a technical demo for a prospect. He wants to know which systems the prospect already runs, which teams would be in the room, who reports to whom, and what projects are underway, so the demo addresses the right problems.

Sumble, a plugin in the Claude marketplace, is described as covering exactly these questions. According to its listing, Sumble shows what technologies an organization uses, who works there and what roles it is hiring for. The listing also says users can explore team structures, reporting lines and active initiatives inside their target accounts, meaning the companies they are pursuing. Tomás would use the technology information to shape his demo, the reporting lines to see who sits above his contact, and the active initiatives to tie his product to work already in progress.